**`purchase_path` on `platform_prepaid_credits_purchased`**

`purchase_path` tells you which kind of credit was bought in a `platform_prepaid_credits_purchased` activity, part of the Claude API compliance feed at `GET /v1/compliance/activities`. A value of `api_credits` means API Console prepaid credits. A value of `usage_credits` means extra usage credits on a subscription plan. The schema also lists a third value, `unspecified`.